Rivet's `videosdk` module has a constructor that uses fields named `clientId` and `clientSecret`. The Rivet SDK reference in the partner-built Zoom plugin for Claude notes that, for this module, those fields map to the Video SDK credentials for the app type being configured. It also gives a warning for anyone shipping such an integration: validate the values against the current Video SDK credential model before release.